Viktor maintains an aging lab server that students reach over SSH for coding sessions in Claude Desktop, many of them from Windows laptops. Nobody has touched its SSH configuration in years, and he wants to know whether it will still connect next term.

Two dates from Claude Desktop v19.39161.1 (2026-12-17) apply, because that release deprecated older SSH methods for Code sessions. From January 4, 2027, Claude may not connect to hosts that offer only `diffie-hellman-*` key exchanges or that need a DSA key. From February 1, 2027, Claude Desktop's built-in SSH client, which is used on some Windows computers, may drop `ecdh-sha2-nistp256` and `curve25519-sha256`.

Viktor checks which key exchanges and key types the server offers. The first date matters if it has only the `diffie-hellman-*` exchanges or needs DSA. The second matters for students whose Windows computers use the built-in client.